**Prospect Search in the Apollo.io Connector for Claude**

Apollo.io appears in the Claude marketplace as a connector whose stated purpose is to find leads by hiring and funding signals, enrich contacts, and manage outreach sequences. The listing calls Apollo a B2B sales intelligence and sales engagement platform connected to Claude, where B2B means business-to-business. Finding leads depends on two kinds of search against Apollo's database, one for individuals and one for organizations.

A search for people works on four attributes: title, seniority, location, and time in role. A search for companies works on six: industry, size, technology stack, funding, hiring, and headcount growth. The technology stack is the set of technologies that a company uses. The two kinds of search meet in one task that the listing names directly, which is finding companies that use a specific technology along with the senior people who work at them.

Signals form a further layer. The connector surfaces three kinds, namely hiring, funding, and headcount growth, and it draws them from company data and from job postings. The same three subjects are also among the company search criteria.

Five of the tools listed for the Apollo.io connector carry search or lookup names. They are `apollo_search_people`, `apollo_search_organizations`, `apollo_search_contacts`, `apollo_search_sequences`, and `apollo_get_job_postings`. By their names, the first two correspond to the people and company searches described above, the next two concern contacts and sequences, and the last concerns job postings, one of the two places from which signals come.